A team on Claude Platform on AWS that wants its agent to draft a release note while a long deploy runs has 11 models to choose from. The Fable family offers Claude Fable 5.2, 5.1, and 5. The Opus family offers Claude Opus 5.6, 5.5, 5, and 4.8. Claude Sonnet 5.6, 5.5, and 5 and Claude Haiku 5.5 complete the set. These are the AWS models for async tools, a beta feature of Claude Managed Agents.